**If IT switches off web search for the whole organization, will my running agents crash?**

They won't. An administrator can turn off web search or web fetch, or restrict their domains, on the Capabilities page of the Claude Console (platform.claude.com/settings/capabilities), and those settings apply in Claude Managed Agents (beta) sessions. When a tool is off, each call to it hands the agent an error result and the session carries on.

Domain restrictions work as a second filter. A search result or fetched URL has to pass the organization's restrictions and also the tool's own domain lists, so a site that you allow on the tool stays unavailable if the organization's restrictions exclude it.